A list filter in Claude's Usage and Cost Analytics API (beta) restricts results to chosen values of a dimension, with or without grouping, and most groupable dimensions have one. Each filter takes up to 100 values. A query string repeats the bracket-notation parameter once per value. Values of one filter combine with OR, and different filters combine with AND. The example matches either model, within one workspace:

```text
models[]=claude-opus-5-6&models[]=claude-sonnet-5&workspace_ids[]=wrkspc_01JwQvzr7rXLA5AGx3HKfFUJ
```